Marcus flipped a menu option in Claude Code so that ignored files would appear when he types `@`. Afterward he opened `~/.claude/settings.json` to see what changed and found nothing new. In one repository, the switch also seemed to do nothing.

The option is **Respect .gitignore in file picker** in `/config`, which corresponds to the `respectGitignore` setting. It controls whether the `@` file picker leaves out files that match `.gitignore` patterns. The toggle writes `respectGitignore` to `~/.claude.json`, a different file from the one he inspected.

Claude Code falls back to that `~/.claude.json` value when no settings file sets the key. For the stubborn repository, Marcus should look for `respectGitignore` in the user, project, local, and managed settings, for example in `.claude/settings.json`. Where none of them sets it, the value from his toggle applies.